**Worked example: turning a chat log into an eval trace**

Suppose a trading assistant built on the Claude API logs one exchange. The user asks for AAPL's price, the app calls a `get_quote` tool, and the reply quotes $187.42. An eval built with `/claude-api build-eval` stores that conversation as `traces/<id>_rep<k>.json`, a JSON list of turns:

```json
[
  {"role": "system", "content": "You are a helpful trading assistant."},
  {"role": "user", "content": "What's AAPL trading at?"},
  {"role": "tool_call", "name": "get_quote",
   "content": "{\n  \"symbol\": \"AAPL\"\n}",
   "thinking": "Need the current price."},
  {"role": "tool_result", "content": "{\"price\": 187.42}"},
  {"role": "assistant", "content": "AAPL is trading at $187.42."}
]
```

The conversion involves three choices. First, the tool invocation is lifted into a turn of its own, with the role `tool_call`, the tool's `name`, and the arguments pretty-printed into the `content` string. Second, the reasoning that came before the call is placed in that turn's optional `thinking` field. Third, the tool's output becomes a separate `tool_result` turn.

Had the user uploaded a screenshot, or had the app generated a chart, the file would be saved as a sidecar file and referenced through the structured `attachments` slot, which lets the report display it inline. The uploaded screenshot is an input, so its reference belongs on the case's row in `results.jsonl`. The generated chart is an output, so its reference belongs on the trace turn.

The claude-api skill's report builder reads these trace files in every variant directory as the per-case transcript. If the runner skips them, the report offers no click-through, and nobody can audit what the app did on a case.